**Moving off `/v1/organizations/tunnels`**

An integration that calls the Admin API endpoints at `/v1/organizations/tunnels` can keep doing so for now, because they stay available during a migration window. They have been superseded, however. Their successor in the Claude API is the Tunnels API, where a single MCP tunnel is fetched with `GET /v1/tunnels/{tunnel_id}`. Anyone migrating must send `anthropic-beta: mcp-tunnels-2026-06-22` and should know that the newer API is a research preview that can change with no deprecation period.